**Q: I'm new to SQL and want to see each column's type and whether it allows nulls. What query does Anthropic's Data Analyst plugin use for that?**

The plugin's `/explore-data` skill, which profiles a table or file, gives a PostgreSQL pattern that reads from `information_schema.columns`. It is intended for use when a data warehouse is connected:

```sql
SELECT column_name, data_type, is_nullable, column_default
FROM information_schema.columns
WHERE table_name = 'my_table'
ORDER BY ordinal_position;
```

`'my_table'` is a placeholder, so replace it with the name of the table you want to inspect. The query returns four fields for each column: `column_name`, `data_type`, `is_nullable` and `column_default`. Your two questions are answered by `data_type` and `is_nullable`. Rows are sorted by `ordinal_position`.